# Decision Guide: Flat or Namespaced Slash Commands in Claude Code

Claude Code slash commands are Markdown prompt files, and a project's shared ones live in `.claude/commands/`. The command-development skill of Anthropic's plugin-dev plugin offers two layouts for that directory. It also notes that `.claude/commands/` is a legacy format and that new skills should use `.claude/skills/<name>/SKILL.md`; both are loaded identically.

**If there are 5-15 commands and no clear categories,** choose a flat structure, with every file directly in the directory:

```
.claude/commands/
├── build.md
├── test.md
├── deploy.md
├── review.md
└── docs.md
```

**If there are 15+ commands with clear categories,** choose a namespaced structure, which sorts the files into subdirectories. The subdirectory leaves the command's name unchanged and shows up as a namespace in `/help`.

| File | Command and label |
|---|---|
| `.claude/commands/ci/build.md` | `/build (project:ci)` |
| `.claude/commands/git/commit.md` | `/commit (project:git)` |

The benefits that the skill gives for namespacing are logical grouping by category, the visible namespace, and related commands that are easier to find.

Besides the two layouts, the skill lists five design practices for the commands themselves:

1. Each command has a single responsibility: one command, one task.
2. The description is clear enough to be self-explanatory in `/help`.
3. Dependencies are made explicit with the `allowed-tools` frontmatter field, which specifies the tools a command can use, when that is needed.
4. Arguments are always documented with the `argument-hint` frontmatter field.
5. Names follow a consistent verb-noun pattern, such as review-pr or fix-issue.